# Code review: an MCP shopping server that keeps its cart in the session

**Submitted design.** The Model Context Protocol (MCP) server under review expects this sequence of tool calls:

```text
add_item()
add_item()
checkout()
```

**Comment 1: the cart is invisible.** None of these calls says which cart it operates on. The cart exists implicitly, one per session. SEP-2567, the Final MCP proposal created on 2026-03-11, uses this exact sequence as its canonical example of session-scoped application state. The same concern applies to any stateful workflow, so it would come up equally for a Playwright browser instance, a database transaction or an open file descriptor held the same way.

**Comment 2: the design depends on a lifetime that we cannot predict.** SEP-2567 observed that sessions had been in the spec for more than a year without settling on one meaning. Some clients opened a session for each tool call, others one per application launch, and others one per page load. Almost none resumed a session. A server author connected to an arbitrary client could not know what scope or lifetime the session would have, and that made it an unreliable container for something like this cart.

**Requested change.** Please adopt the explicit state handle pattern from SEP-2567, in which the server mints an identifier and later calls receive it:

```text
create_basket()            -> returns basket_id
add_item(basket_id, ...)
add_item(basket_id, ...)
```

The new `create_basket()` tool hands back a `basket_id`, and the model passes that value into each subsequent call that concerns the basket.

**Note for the author.** SEP-2567 records the design as it was accepted. Check the current MCP specification and its changelog for the requirements that bind the implementation.